**Should you trim the history after a model switch drops thinking?**

No. If a conversation with preserved thinking moves to a Claude model that can't read the earlier model's thinking blocks, the Claude API drops them, and you continue to send the full conversation. A block produced by a different account is dropped too. Neither event points to a mistake in how you build requests. With the beta header `thinking-binding-controls-2026-08-01`, both show up in `input_transformations` as `thinking_dropped`: the first with the reason `model_binding_mismatch`, the second with `organization_binding_mismatch`.